**Why admin-console settings don't reach Claude Code in Cowork**

Signing in with a Team or Enterprise account doesn't cause Claude Code to fetch admin-console settings during a Cowork session in Claude Desktop. When Cowork runs remotely, Claude Code gets no policy from the console and none from the device. When Cowork runs on the user's machine, the available route is policy deployed to that machine. A Claude Desktop configuration can close that route too, by setting `requireCoworkFullVmSandbox`.